**`SessionStart`, `Setup` and `SubagentStart` hooks: a clearer error in Claude Code**

`SessionStart`, `Setup` and `SubagentStart` are hook events in Claude Code. Version 2.1.142 (May 14, 2026) improved the configuration error for them. If a prompt-type or agent-type hook was configured for any of the three, the error told the user clearly to "use a command-type hook instead".